Code review at a travel-expense startup turns up a wrapper that switches features off whenever the word "AWS" appears in the config. The author assumed that any AWS route to Claude carries Amazon Bedrock's reduced feature set.

That assumption is wrong for Claude Platform on AWS. Bedrock is partner-operated and offers a feature subset, whereas Claude Platform on AWS is operated by Anthropic and is treated like the first-party Claude API, with same-day parity apart from per-feature exceptions in Anthropic's platform availability listing. Bedrock's restrictions should not be applied to it.

Managed Agents differs in just three ways there. A session runs autonomously, without user events, for 6 hours at most before reauthentication. Sessions on self-hosted environments cannot attach memory stores. Self-hosted workers authenticate with IAM/SigV4 or an AWS-Console API key plus the `AnthropicSelfHostedEnvironmentAccess` managed policy, since Console-generated environment keys don't work.